Indirect competitors, as defined by the competitive-brief skill in Anthropic's product-management plugin, are products that solve the same problem but differently. They take another approach to the same user need, and the skill's example is spreadsheets versus a dedicated project management tool. The category also includes "non-consumption", because sometimes the competitor is doing nothing or using a manual process.